**Why does my wrapper script break Agent SDK startup?**

*I launch Claude Code through a shell wrapper from the TypeScript Agent SDK and get `initialize_not_first`. A colleague got `initialize_fields_not_delivered`. Same problem?*

They differ, though both involve stdin. Each is a value of `startup_failure_reason`, the result field that says why Claude Code refused to start.

`initialize_not_first` means the first line on Claude Code's stdin wasn't the expected `initialize` control request. In a wrapper script that starts Claude Code, pass stdin through unchanged. This value requires Claude Code v2.1.317 or later.

`initialize_fields_not_delivered` means Claude Code couldn't use the settings the SDK sent over stdin. One trigger is setting `settingsDelivery` to `'initialize'` while also passing `--settings` in `extraArgs`. This value requires Agent SDK v0.3.345 or later.